**`cmek_key_disabled` and `cmek_key_network_blocked`**

`cmek_key_disabled` and `cmek_key_network_blocked` are two error codes that the Plugins API's Create Plugin endpoint can return. Each one comes with HTTP status 400, and each appears as the value of `error.details.error_code` in the response body. Create Plugin is `POST /v1/organizations/plugins`, the request that creates an organization-owned Plugin and its first version from uploaded files. The Plugins API serves Claude Enterprise organizations only, which excludes Claude Platform (Claude Console) organizations and organizations with HIPAA readiness enabled.